When the Anthropic Java SDK's built-in network options have been tried and don't cover what an application needs from OkHttp, the application can maintain its own version of the SDK's HTTP client class. The `anthropic-java` dependency is swapped for `anthropic-java-core`. The class to copy and modify is `OkHttpClient`, found in `anthropic-java-client-okhttp`. The modified client is then used to construct either `AnthropicClientImpl` or `AnthropicClientAsyncImpl`.